**Q: As a statistician, my understanding is that protocols drafted with Anthropic's clinical-trial-protocol skill keep unreachable participants in the ITT population. Correct?**

Yes. Under the clinical-trial-protocol skill in Anthropic's anthropics/healthcare repository, a participant who is lost to follow-up (LTFU), meaning they miss scheduled visits and cannot be contacted despite documented attempts, is included in the intent-to-treat (ITT) analysis. The analysis uses their data up to the last contact, and missing data is handled per the statistical analysis plan, which the skill cross-references as Section 10.4.10. There are reporting duties as well. The sponsor is notified of the loss to follow-up, and the IRB receives a report per IRB requirements.